A product manager is scoping an Android app for remote property viewings. Participants can already get into a call, and she asks her team what the app must deal with between joining and hanging up. The Meeting SDK Android lifecycle in the partner-built Zoom plugin, from Anthropic's knowledge-work-plugins repository, calls this step in-meeting event handling. It is the fifth of six steps and covers audio, video, chat, share, BO and recording, where those are enabled. That condition limits the step to the features that are turned on. One step follows it: leaving or ending the meeting, together with release and cleanup. Her scope needs an entry for handling the enabled event types and another for the exit and cleanup work that closes the sequence.